**Q: Explain it like I'm on day one: what is "thinking" on Claude Platform, and do I have to look at it?**

Thinking is the work Claude does before it gives you an answer. With it, Claude can reason through a problem first, for example a multi-step math question, and reply afterward.

You don't have to look at it, because you choose how much of that reasoning you see. The `display` setting controls this. With the value `"omitted"`, for instance, the Claude API sends no thinking text ahead of a streamed answer. When you do see text in a thinking block, it is a summary that keeps the key ideas, not the raw thinking. Either way, you pay for the full thinking.